Significant capacity had to be rolled out across multiple regions, each in line with local data processing requirements, and security standards, privacy standards and strict compliance protocols had to be met as well. Those were the enterprise conditions that Anthropic's case study describes for one legal AI rollout: the integration of Claude into the platform of Harvey.